Four example desktop apps show what a developer could build on Zoom's Meeting SDK with Electron. The first is an internal meeting client for the desktop, the second a recorder assistant focused on compliance, the third a dashboard for support operations, and the fourth a desktop meeting copilot assisted by AI. All four are sketched in `high-level-scenarios.md`, a concepts page in the Meeting SDK Electron skill of the Zoom plugin for Claude, which lives at `partner-built/zoom-plugin` in the GitHub repository `anthropics/knowledge-work-plugins`.